**I pushed an SSH connection to our Claude Desktop users and told them to look under "SSH" in the environment picker. Nobody can find it. Did the push fail?**

Not necessarily. Check two things first. A connection pre-configured with the `sshConfigs` key appears only after the user quits and reopens Claude Desktop, so an app left open won't show it yet. The heading also depends on the version: the connection is listed under **Other machines**, and only versions before Claude Desktop 19.28495.1 list it under **SSH**. Users should look for the value of the entry's `name` field. An entry with `"name": "Build server"`, for instance, shows up as **Build server**.